Revyl, a plugin in the Claude marketplace for browsing Revyl Atlas and running live iOS and Android cloud devices, connects through an account sign-in. The user signs in with their Revyl account and then chooses the organization to connect. An API key is not required, and nothing has to be installed locally.